**Reading the round-trip time and verdict from an Inference hooks trial request**

The latency figure shown after a successful trial of an AI security server covers one request, made over a new connection, and counts the connection handshake. Next to it is the verdict the server gave a synthetic prompt, allow or deny, so a server that denies everything is noticed before enforcement starts. The trial draws its URL and headers from the form's current contents rather than from what was saved, meaning stored header values need re-entering beforehand. In Claude Enterprise Inference hooks, this control is **Test connection**.